# Troubleshooting: 400 errors after changing `claude-opus-5` to `claude-fable-5-2`

**Symptom:** A Messages API request that worked on Claude Opus 5 returns a 400 error on Claude Fable 5.2. Check the request for these four settings.

**The request sends `thinking: {type: "disabled"}`.** Claude Opus 5 accepts this at an effort level of `high` or lower. Claude Fable 5.2 always uses adaptive thinking, in which the model decides when and how much to think, and it rejects the setting at every effort level. Delete the field and use lower effort levels to limit token spend. Also revisit `max_tokens`, which covers thinking plus response text, and pick content blocks by `type`.

**The request forces a tool call.** Claude Fable 5.2 refuses `tool_choice` `any` and `tool`. Send `auto` with an explicit instruction and tools marked `strict: true`, or switch to JSON outputs. Organizations with customer-managed encryption keys have neither strict tool use nor JSON outputs on Claude Fable 5.2. They keep `auto` and the instruction, and validate the tool input in their own code.

**The request declares `computer_20251124`.** Amazon Bedrock is the only platform where Claude Fable 5.2 doesn't return a 400 error for this earlier computer use tool. Everywhere else, declare `computer_toolset_20260801` and update the agent loop for the toolset.

**The advisor is still an older model.** The advisor tool, in beta, pairs the model doing the work (the executor) with an advisor model. A Claude Opus 5 executor takes several advisors, including Claude Opus 5 and Claude Fable 5.1. With Claude Fable 5.2 as executor, only two values of the advisor's `model` work: `claude-fable-5-2` and `claude-mythos-5-2`.